**Q: I'm reading through the law-student cold-start-interview skill for ideas on my own setup flow. Its cap of 2-3 questions per turn counts subparts, doesn't it?**

It does. The skill, part of the `law-student` plugin in Anthropic's anthropics/claude-for-legal repository, spells out that "Never ask more than 2-3 questions in one turn" means 2-3 answerable prompts, subparts included. One question with 5 subparts is 5 questions, which puts it over the limit.

There is also a practical test for Claude to apply: can the user answer without scrolling? Questions that don't fit on one screen are too many. Where possible, the skill prefers structured tap-through questions, because they require neither scrolling nor typing.